**Q: Reading through Zoom's classic scopes, I noticed "List deals" twice under one scope. I'm guessing one is the current API and the other an older version?**

That's the right reading. In Zoom's classic OAuth scope list, as reproduced in the Zoom plugin's `classic-scopes.md` file in anthropics/knowledge-work-plugins, many Zoom IQ APIs appear twice under a scope: once as the current version and once with a [Deprecated] label. List deals does this under `iq_deal:read`. Other examples are List conversations and Upload IQ file under `iq_conversation:write`, and Get a user's playlist under `iq_playlist:read`. Some APIs appear only once, such as List scheduled meetings.